A platform engineer wrote a nightly job that loops over several analytics endpoints and appends the same breakdown by product to every request. The skills call succeeds, but the call for chat projects is rejected each night.

The shared parameter is the cause. Among the Claude Enterprise analytics endpoints, `/apps/chat/projects` does not support the product dimension, the one that labels activity as `chat`, `claude_code`, `cowork` and so on. A `product` entry there is rejected in either place it could appear: in `group_by[]`, which breaks results out by a dimension, and in `filter[]`, which scopes them. Swapping `group_by[]=product` for `filter[]=product:chat` would be refused as well.

The job should leave `product` out of the projects request and keep it for Get Skill Usage (`/v1/organizations/analytics/skills`), which accepts it in both parameters.